**Baseline and strict review policies for plugins, compared**

A Claude Enterprise security team using the Plugins API can flag plugins at two levels of strictness. Both rely on `reach`, a one-value summary of how far a version reaches (`remote`, `privileged`, `contained` or `null`), and `content_scan`, the scan result.

| Test | Baseline | Strict |
| --- | --- | --- |
| `reach` is `remote` (for example, an MCP server or a CLI) | Flag | Flag |
| `content_scan.assessment` is `warn`, `fail` or `unknown` | Flag | Flag |
| `content_scan.status` is `errored` | Flag | Flag |
| `reach` is anything but `contained` | No | Optional |
| `content_scan` or its `assessment` is `null` | No | Optional |

The two strict tests can be adopted singly or together. Testing for "not `contained`" brings in `privileged`, the unclassified `null`, and any value introduced later. Testing for a `null` scan catches plugins with no completed scan reported, and where content scanning is off it can match every plugin.

Two baseline tests deserve care. A `warn` may be a failed scan that was allowed in claude.ai, so drop it only if every such allowance is acceptable to you. An `errored` scan has no `assessment`, which is why it needs its own test. If its `reason` is `null`, that state lasts as long as the compliance configuration that prevented the scan stays in place, and the plugin is flagged on each run.

Neither policy sees past the served version from the plugin list alone. When `latest_version_id` differs from `served_version_id`, list the plugin's versions to examine the unserved one. The `reach` tests also read a stored value, which may understate an older version.